**Is the trace format right? Asking without a full build**

Sometimes the only question about an eval hill-climbing flow is whether its conversation traces are formatted correctly, and a rendered HTML page is unnecessary. The claude-api skill answers that question with a mode that points out the usual trace-format errors and skips rendering. It is invoked as `build-report.mjs <flow> --check`. One condition applies: the full viewer must be on disk, since this capability is not part of the lite fallback builder used by `/claude-api hillclimb`.